**How to Get a First Answer from Coefficient SuperAgent**

These steps cover starting with Coefficient SuperAgent, the business data plugin in the Claude marketplace, from sign-in to sharing a result.

1. **Sign in with a work account.** This is the first step the listing gives for getting started.

2. **Make sure a data source is connected.** The workspace needs at least one connected data source. If it has none yet, SuperAgent can provide the link to connect one.

3. **Ask in ordinary words.** Type the question as you would put it to a colleague, for instance "What was new pipeline by region last quarter?" Coefficient's listing says SuperAgent replies the way your data team would and supplies the lineage to back the answer up.

4. **Inspect how the answer was built.** Every answer shows which source data SuperAgent queried and which filters and calculations it applied. To verify the figures yourself, open the rows behind the answer in a data table that you can sort and search.

5. **Use a Playbook for repeated work.** When your team has Playbooks for work it does again and again, SuperAgent can run them.

6. **Share the result.** An answer or a chart can go out in Slack or by email. Claude asks you to confirm first, so nothing is sent until you approve it.